Agent Skills use one request shape on the Claude Messages API, whichever source they come from. An Anthropic Skill and a custom Skill each require code execution, sit in the same `container` structure, and run in the same execution environment. The sources differ only in origin and management. These two Python entries for `container.skills` have the same fields:

```python
{"type": "anthropic", "skill_id": "pptx", "version": "latest"}
{"type": "custom", "skill_id": "skill_01AbCdEfGhIjKlMnOpQrStUv", "version": "latest"}
```